**Which hooks can still approve an action**

A hook that lives in your Claude Code settings or in a plugin kept its power to approve after the release of December 10, 2026. A hook attached to a skill, a command or an agent did not, because its approvals were ignored from then on. This split was introduced by Claude Code 2.1.345, and it applied to auto mode.